For one unusually tangled timetable, a school-scheduling service wants a single run on a different model. Its saved assistant uses `claude-opus-5-6` at high effort, and all other schools should keep that setup.

Claude Managed Agents (beta) allows per-session overrides. An agent is the stored, versioned configuration, and five of its fields can be overridden for one session while the agent stays unchanged: `model`, `system`, `tools`, `mcp_servers` and `skills`.

The `model` override has a catch. It replaces the agent's whole `model` object, so the agent's own `effort` does not carry over. An override that names only `claude-opus-5-5` leaves the saved high setting behind. To run this session at high effort, the developer puts `effort` inside the override's `model` object:

```json
{"id": "claude-opus-5-5", "effort": "high"}
```